**Traces enabled on a destination, but none arriving**

Setting `traces: true` on a `telemetry.forward_to` entry is only part of what tracing through the Claude apps gateway needs. Every Claude Code client also needs a variable that the gateway does not push on its own, so it has to be added to a managed policy's `env` block. Approval happens in the security approval dialog developers already see for the gateway-pushed endpoint. The variable and value are `CLAUDE_CODE_ENHANCED_TELEMETRY_BETA=1`.